**In what order does Claude's prompt caching read a request? I always thought the system prompt came first.**

The tool definitions come before it. Prompt caching on the Messages API hashes the request prefix in a fixed sequence: `tools` first, `system` second, `messages` last. The prefix is everything up to the cache breakpoint, the point that marks the end of the cached content.

To get a cache hit, that prefix has to be identical to the prefix of a recent request, byte for byte. A close match or a rewording with the same meaning does not count. The order explains why early edits are costly: a change to `tools` invalidates the cache for the entire conversation, and a change to `system` misses the cache for the system prompt and the cached messages behind it.